Makebox is the connector included in Seasonal Planner for Etsy, a Claude marketplace plugin for planning seasonal Etsy listings around US holidays. The plugin's listing describes it with the line "Connects to mcp.makebox.ai". Makebox appears under "What's included" alongside the plugin's five skills: after-season-cleanup, schedule-season-change, season-keywords, season-tag-plan and seasonal-calendar.